# Worked example: one contracts project, two Claude modes

An operations manager has a folder of supplier contracts on her laptop and a vague sense that they need reviewing. She uses both Claude Chat, the conversational mode, and Claude Cowork, the mode for delegated work, at different stages.

**Stage one: deciding what to look for.** She does not yet know which terms matter. The goal is unsettled, no files are needed, and she wants someone to think alongside. That describes a Chat task, since Chat is the better fit for a thought partner, a one-off question or anything light on context. After a few exchanges she settles on renewal dates and notice periods.

**Stage two: doing the review.** The situation has changed. She can now name the deliverable, a table with one row per contract, and producing it takes many steps over many source files. Clear deliverables with multi-step, multi-source or long-running work belong in Cowork, so she switches.

She points Cowork at the folder and writes: "Check every contract here and produce a table of renewal dates and notice periods."

Two abilities that only Cowork has come into play:

- **Local folder access.** Cowork opens the contracts where they already are. She uploads nothing and downloads nothing, and the table is saved in the folder next to the contracts.
- **Parallel work.** Each contract can be checked without reference to the others. Because the parts are independent, Cowork handles them simultaneously and does not queue them up one by one. Researching five companies would be split in the same way.